**Kickoff checklist for a support ticket classifier on the Claude API**

Use this list at the start of a project in which Claude will sort customer support tickets by intent, urgency and other criteria.

**Tools and access**

- [ ] The Anthropic SDK is installed.
- [ ] A credential for the Claude API is available. Workload Identity Federation is one option for a service, and CLI sign-in is one option for work on your own machine.
- [ ] The team can access the existing support ticketing system and knows how it works.

**Data**

- [ ] A sample set of historical support tickets has been collected for testing.
- [ ] Labeled examples, meaning tickets paired with their correct category, are on hand. Claude's pre-trained model can classify tickets effectively with just a few dozen of them, whereas traditional machine learning requires massive labeled datasets. The smaller requirement significantly cuts the time and cost of data preparation.

**Categories**

- [ ] The user intent categories, which describe what a customer is asking for, have been drafted. These examples can serve as a starting point:
  - problems: technical issue, security concerns, emergency support
  - accounts and transactions: account management, order-related, service request
  - information and learning: product information, user guidance, training and education, integration and API
  - others: feedback, compliance and legal

**Work ahead**

- [ ] Write the classification prompt.
- [ ] Deploy it.
- [ ] Evaluate the routing it produces.
- [ ] Improve the routing based on that evaluation.